**Submit, collect, retry**

Suppose an app has 400 support tickets for Claude to summarize and no one is waiting on the output. It first submits all 400 requests to the Claude API in a single call. Once Claude has finished, the app collects the results. It then goes through them to separate successes from failures, and places the failed requests in a new batch for another try. This submit, collect and retry sequence is how a Message Batch is used.